# Workspaces and key registrations: two families of organization routes

Claude Platform on AWS controls access through AWS IAM, and every API route maps to an action with the prefix `aws-external-anthropic`. Two families of those actions govern routes under `/v1/organizations`: one for workspaces and one for customer-managed encryption key (CMEK) registrations.

The workspace collection is `/v1/organizations/workspaces`. A `POST` to it requires `CreateWorkspace`, and a `GET` requires `ListWorkspaces`, which is account-scoped. On a single workspace, `/v1/organizations/workspaces/{id}`, `GET` is `GetWorkspace` and `POST` is `UpdateWorkspace`. Workspaces cannot be hard deleted. The only removal is `ArchiveWorkspace`, at `POST /v1/organizations/workspaces/{id}/archive`, and it stays available under a policy that denies `aws-external-anthropic:Delete*`. Closing all workspace write routes takes denials of `CreateWorkspace`, `UpdateWorkspace`, and `ArchiveWorkspace`.

The key collection is `/v1/organizations/external_keys`, where `POST` is `RegisterKey` and `GET` is `ListKeys`. On `/v1/organizations/external_keys/{id}`, the methods `GET`, `POST`, and `DELETE` map to `GetKey`, `UpdateKey`, and `DisableKey`. Here `{id}` is the AWS KMS key ARN in URL-encoded form. All five key actions are account-scoped, so they take `Resource: "*"`, and a workspace ARN has no effect on them.

A registration is the organization's record that a given KMS key ARN is registered. The five actions work on that record only: they never create, change, or disable the key inside AWS KMS. `DisableKey` therefore removes the registration and leaves the KMS key as it was. The platform rejects the call for as long as any workspace still uses the key.